**Resumable Messages and refused requests**

*Short one:* Some of our Claude API calls have Resumable Messages turned on. One got `stop_reason: "refusal"`. Run it through our usual try-the-next-model loop?

*Answer:* Not for that request. The basic client-side pattern, where you send the same request to each model in order until one doesn't refuse, isn't the procedure to follow when the refused request turns on Resumable Messages. Claude Platform has separate guidance for that case, "Refusals and fallback with Resumable Messages", and you should follow it instead. The deciding factor is the request that was refused. If it enabled Resumable Messages, use the dedicated procedure. Your other requests, the ones without the feature, can keep using the ordinary loop over models such as `claude-haiku-5-5` and `claude-sonnet-5-5`.